Luis asked Claude to sort his support inbox and then wrote fragile string matching to dig a category out of the prose reply. In the email-agent demo of Anthropic's claude-agent-sdk-demos repository, a listener (an event-driven TypeScript script) avoids that parsing by calling `context.callAgent`, which returns a structured answer. The call takes a `prompt`, a `schema` and an optional `model`. The `schema` is a JSON Schema of `type: "object"` with `properties` and `required`, and the type parameter is a TypeScript interface that matches it. The `smart_classifier` example passes `model: "haiku"` for fast classification; the option also accepts `"sonnet"` and `"opus"`. This shortened version keeps two of the example's fields.

```typescript
interface ClassificationResult {
  priority: "high" | "normal" | "low";
  reasoning: string;
}

const classification = await context.callAgent<ClassificationResult>({
  prompt: `Classify this email:\n\nSubject: ${email.subject}`,
  schema: {
    type: "object",
    properties: {
      priority: { type: "string", enum: ["high", "normal", "low"] },
      reasoning: { type: "string" }
    },
    required: ["priority", "reasoning"]
  },
  model: "haiku"
});
```